**I get that session calls in Claude Managed Agents aren't ZDR eligible, since sessions hold transcripts. But creating agents and environments is just config, so those endpoints are treated differently, right?**

They are not treated differently. The data handling status of Claude Managed Agents (beta) applies to three endpoints: `/v1/agents`, `/v1/sessions` and `/v1/environments`. For all three, the status has the same two parts. First, they are not eligible for zero data retention (ZDR), except for self-hosted Managed Agents under Legacy ZDR. Second, they are not eligible for HIPAA, which holds for all Managed Agents sub-features. You are correct that sessions are stateful and that transcripts persist until you delete them, but the status is not limited to `/v1/sessions`.